An engineering firm's two partners just lost a federal bid they thought was strong. They can only guess whether price, experience or something else sank it, and one partner wants to forget it and move on.

The grant-rfp-writer skill in Anthropic's Small Business plugin advises taking the debrief on federal losses. Its reference file `opportunity_sources.md` gives three reasons: the debrief is usually available on request, most small businesses skip it, and it is the only place the actual scoring becomes visible. Availability is "usually," so it is not guaranteed, and the partners have to ask.

The skill also has a place to store what they learn. In its pipeline record, which holds every opportunity ever touched along with a state, the Lost state means not awarded and includes the debrief if one was taken.